**`/v1/agents`, `/v1/sessions`, `/v1/environments`: ZDR status? HIPAA status?**

All three Claude Managed Agents endpoints carry the same pair of statuses. None of them is eligible for HIPAA, and that ineligibility applies to all Managed Agents sub-features. They are also not eligible for zero data retention (ZDR), with one exception: self-hosted Managed Agents under Legacy ZDR. Sessions in Managed Agents are stateful resources, and their transcripts persist until you delete them. Managed Agents itself is in beta on the Claude API and Claude Platform on AWS, and it requires the `managed-agents-2026-04-01` beta header.